**Q: I'm new to Zoom RTMS. My plan was to build the whole thing in the browser with no server. Will that work?**

Rethink that plan first. According to the RTMS 5-Minute Preflight Runbook in the Zoom plugin (anthropics/knowledge-work-plugins), Zoom RTMS is backend-first media ingestion. A frontend is optional, and when you have one, it should consume what the backend outputs, over a channel such as WebSocket or SSE. The runbook puts this check at the top of its list and is blunt about it: "If implementation assumes frontend-only RTMS behavior, redesign first." In practice, your browser code would sit downstream of a backend that ingests the media and forwards its results to the page.